`ClaudeForFoundationModels` is the name to add to your target's dependencies once the beta Claude for Foundation Models package is part of a Swift project. The same name appears in the import statement, where it sits next to `FoundationModels`, Apple's framework:

```swift
import FoundationModels
import ClaudeForFoundationModels
```

Listing it on the target is a separate step that follows adding the package.